After a configuration rollout, Fatima hears that some Claude Code cloud sessions on her company's servers have trouble at launch. She changed both the repository checkout script and a script that runs at session start, and she needs to know which to roll back.

The Claude Code self-hosted runner, which executes these sessions in a self-hosted environment (public beta, Team and Enterprise plans), tracks the two cases in different Prometheus counters.

`claude_code_self_hosted_runner_session_init_errors_total` counts sessions that failed before reaching init. The causes are a checkout hook failure, git prep, a token issue, or a crash of the session's child process before init.

`claude_code_self_hosted_runner_session_start_hook_errors_total` counts `SessionStart` hooks that reported an error outcome, adding one for each failing hook execution.

Fatima compares both around the rollout time, remembering that the first counts sessions and the second counts hook executions.